Trail descriptions for a regional parks app were being drafted in bulk when a ranger halted the job to report a closed footbridge. Twenty minutes later nothing new has appeared, and the developer assumes the work will pick up again unprompted.

It might not. The halt was a `user.interrupt` to a Claude Managed Agents (beta) session, and the drafting is a dynamic workflow run, a job the agent spreads over phases and threads. After an interrupt, runs might wait for a `user.message` asking the agent to continue them. The app's Resume action should send one:

```text
The footbridge on the river loop is closed. Please continue your runs.
```

Order matters when money has run out. If the session is `idle` with `budget_reached`, raise or remove the budget before sending the message, because a `user.message` returns 400 in that state.